A land surveying firm wants to know which of Claude's actions could touch the internet or its map archive. The developer hopes the descriptive object attached to each action will list what that tool has access to.

It won't. In Inference hooks, a feature limited to Claude Enterprise organizations, each `tool_use` block in a tool call frame carries `tool_info`, and that object answers a different question: who runs or provides the tool. What the tool can reach isn't reported. A value like this tells the firm's AI security server that the Claude API runs the tool, and says nothing about its access:

```json
{"type": "platform", "tool_type": "web_search_20250305"}
```

The developer can use `tool_info` to identify the provider. For content the firm doesn't want in an action, the server should scan the call's entire `input`, which works however the tool is labeled.